**Three kinds of management work on one pairing of tools**

Delivering projects, managing resources, and managing contracts can all run on Claude and the monday.com work management platform used in combination. As of August 20, 2026, when Anthropic published its article on monday.com's agent-first rebuild, a family-owned seafood company was handling all three functions this way. That company is Cooke, founded in Blacks Harbour, New Brunswick.